Code execution, as a tool in the Claude API, is put to work when a request benefits from computation or file handling. On supported models such as `claude-opus-5-6`, Claude runs code for non-trivial math, meaning large numbers, many steps or precision-sensitive results. It also does so for data analysis, file parsing or visualization, for algorithm execution or simulation, and when the user explicitly asks it to "run," "compute," or "execute" something.